**My MCP tool icon is an SVG, so it has no fixed pixel dimensions. What am I supposed to put for its size?**

Use `["any"]`. The `sizes` field of an `Icon` object in the Model Context Protocol specification (2026-07-28) is an array of strings, and `"any"` is the value for scalable formats such as SVG. A single size is written as `["48x48"]`, and multiple sizes are listed together, as in `["48x48", "96x96"]`. You can also omit `sizes`, because it is optional.

```json
{
  "src": "https://example.com/icon.svg",
  "mimeType": "image/svg+xml",
  "sizes": ["any"]
}
```

Keep in mind that SVG support is recommended rather than mandatory for clients that render icons.